**Worked example: one campaign with the Migma plugin**

Suppose the owner of a small tea shop uses Migma, the email marketing plugin for Claude, to announce a new blend.

*Choosing recipients.* She does not set filters. She describes in words the people she wants to reach, and Migma suggests segments, meaning portions of her audience, using AI. The plugin's audience tools include `migma_create_segment` and `migma_delete_segment`, `migma_create_tag` and `migma_delete_tag`, and for contacts `migma_add_contact`, `migma_bulk_import_contacts`, `migma_create_contact_import` and `migma_batch_delete_contacts_by_email`. Migma's listing gives its reason for targeting: relevant emails keep subscribers around, lift engagement and help campaigns convert.

*Drafting.* She asks for a campaign, and the preview shows up in the conversation. She requests a shorter headline in plain language. For a last adjustment she opens the email in Migma's visual editor and changes it by hand. Migma can also create welcome series and transactional emails.

*Approving.* At this point nothing has been sent, because Migma waits for her yes. She looks over the audience, recipient count, sender, subject and final preview. She sends from Migma, though she could instead have pushed the finished email to Klaviyo, Mailchimp or HubSpot.

*Learning.* Afterwards she asks for delivery, opens, clicks and bounces. Claude takes the strongest of those signals and turns them into the brief for her next email.